# Log Reference: Four Rejection Labels for an Inference Hooks Server

An on-call engineer can act faster when each refused request carries a label. The labels below are suggestions for your own logs, not platform values. They suit an AI security server, the HTTPS endpoint that Anthropic calls for allow or deny verdicts when a Claude Enterprise organization uses Inference hooks.

| Label | Trigger | First thing to check |
| --- | --- | --- |
| Missing headers | `webhook-id`, `webhook-timestamp` or `webhook-signature` not found | Whether the lookup ignores case |
| Outside window | Timestamp over 5 minutes from local time | The server's clock |
| Mismatch after rotation | No signature matches the new secret | Whether the previous secret is still loaded |
| Unsigned | No signature under any casing | Whether the organization has a secret |

**Missing headers.** The names leave Anthropic in lowercase, but a proxy is free to re-case them.

**Outside window.** The header is a decimal string of Unix seconds. The 300-second tolerance applies to past and future values alike, and a larger gap points to a replay or to clocks that disagree.

**Mismatch after rotation.** Rotating the signing secret takes effect at once. Requests signed with the previous secret can still come in for about a minute, along with those already in flight, so verify against both secrets during the switchover.

**Unsigned.** Refusing is correct. Enabling the feature requires a secret, and once one exists every request is signed, even the connection test. Only an organization that enabled Inference hooks before that requirement differs: it sends unsigned requests until its administrator generates a secret. Accept them until the administrator confirms that the secret exists, and no longer.

Record `webhook-id` beside each label. It is unique to the delivery, matches `request_id` in the body, and works as an idempotency key.